A fitness-coaching company changed domains and set its old host to forward everything to the new one with a 301. Agent notifications stopped at once.

Claude Managed Agents webhooks (beta) never follow redirects. Any `3xx` response disables the endpoint on the first attempt, with no retry, and sets its `disabled_reason` to `auto-disabled: endpoint URL returned a redirect (3xx)`.

Moving an endpoint takes three steps:

1. On the Webhooks page of the Claude Console, add a new endpoint with the new URL and the same event types.
2. Delete the old endpoint.
3. Update `ANTHROPIC_WEBHOOK_SIGNING_KEY`, because the new endpoint has its own `whsec_`-prefixed signing secret.

Events emitted while the old endpoint was disabled are not replayed, so the company should fetch the affected resources through the API to catch up.